Someone who wants to see and approve Claude's plan before any work begins can ask for that in a chat or a task in Claude Desktop. Claude plans first and holds off until the user has approved. For third-party (3P) deployments, this came to chats and tasks with v20.24353.0 on 2027-01-05, and the feature is called plan mode.